Two engineers on a drone-photography booking tool disagree over a what-if. One argues that if the key attached to their Claude workspace is switched off, they must also lock the bucket, or Anthropic could still make sense of all that's stored there. For Sealed Safety Data, locking the bucket isn't what decides it. Their Claude Platform workspace pairs customer-owned storage with a customer-managed key (CMEK), the key the company holds in its own key management service. Anthropic encrypts Sealed Safety Data under that key before writing it to the bucket. Once the customer-managed key stops working, Anthropic can't decrypt that stored content, whatever happens to the bucket's key. After a disable, that point arrives within about an hour. The reasoning doesn't extend to Transcripts and Safety Cases in the bucket, which only the bucket's key encrypts.